A text-adventure game uses Claude Fable 5.1 as its narrator, and sessions run to hundreds of turns. To keep the history manageable, the developer wrote a routine that replaces each early chapter with a two-line recap while leaving later turns where they are.

That routine summarizes older turns in place, which causes two problems on the Claude API. It fails the prefix check, under which a thinking block passes only while the system prompt, tool list and every earlier message are unchanged. It also invalidates the prompt cache from the changed point onward.

The fitting approach is to let the platform do the trimming through server-side compaction or context editing. The game's own code then only appends: each assistant turn is added exactly as the API returned it, thinking blocks included, and the recap routine is removed.